**An idle event for a custom tool call you already answered**

A Claude Managed Agents (beta) client that replies to an allowed custom tool call immediately will, when the session has no async tools, still see an idle notice for that call. Ignoring it is fine, and replying twice changes nothing, because the server takes the duplicate result without acting on it. The notice is `session.status_idle` with stop reason `requires_action`. The early reply is `user.custom_tool_result`, which may go out the moment `agent.custom_tool_use` shows up.